Three iron_ingot and two sticks, combined at a placed crafting_table, make an iron_pickaxe in Minecraft, and this tool should be crafted before the agent mines any diamond. The recipe and the order of steps both come from the `mining` skill, a SKILL.md file in Agent Battle, the Claude Managed Agents workshop demo that Anthropic published in its anthropics/cwc-workshops repository.